The engineering manager at a fintech startup is weighing a coding assistant for her team and has two worries: that developers won't use it, and that getting code changes through will take just as long. Matillion, a European data integration company, has numbers on both points. According to Anthropic's case study, eighty percent of Matillion's developers adopted Claude Code. Those developers reported an average 41% reduction in time spent on pull requests. The 41% is based on Matillion's internal surveys, so it reflects what developers reported about their own work. When she shares it with her team leads, she can quote the adoption rate and the time reduction together and label the second as survey-based.